**How do I look up just one person in our organization through the Claude API?**

*I have a teammate's user ID and I want their record. Is there a call for a single member?*

Yes. The Claude API has an endpoint called Get User for this:

```
GET /v1/organizations/users/{user_id}
```

It retrieves one member of the organization, identified by user ID. Replace `{user_id}` in the path with your teammate's ID, so a full request URL looks like `https://api.anthropic.com/v1/organizations/users/user_01WxYzAbCdEfGhJkMnPqRsTu`. The method is `GET`. A successful call gives you back that one member as an `OrganizationUser` object, which is the API's representation of an organization member.